**Reading an inherited script's final call to Claude**

Grace has taken over a colleague's product Q&A script and finds prompts that begin with "Human:" and end with "Assistant:". She wants to know what the last step sends.

The script follows the Claude Cookbook's Pinecone RAG (retrieval-augmented generation) tutorial, published February 18, 2024. It uses the Anthropic Python SDK, and the pattern was written for the older claude-2.1 model:

```python
client = anthropic.Anthropic(api_key=ANTHROPIC_API_KEY)

def get_completion(prompt):
    completion = client.completions.create(
        model="claude-2.1",
        prompt=prompt,
        max_tokens_to_sample=1024,
    )
    return completion.completion

answer = get_completion(create_answer_prompt(results_list, USER_QUESTION))
```

`create_answer_prompt` builds a single string of the form `\n\nHuman: ... \n\nAssistant:` containing the retrieved product descriptions (`results_list`) and the original question (`USER_QUESTION`). `get_completion` sends that string to `client.completions.create` with `model="claude-2.1"` and `max_tokens_to_sample=1024`, then returns the text found in `completion.completion`.